Consider an agent loop that makes tool calls mandatory on every step and is then switched to the model ID `claude-fable-5-2`. Its requests will fail with a 400 error, because Claude Fable 5.2 does not support forced tool use. The setting responsible is `tool_choice`, specifically its `any` and `tool` types, which are the two that force a tool call.